**Q: Our people sign in to Claude for M365 with Claude accounts, and the basics are running. Now they want MCP connectors and the work across apps feature. Are extra firewall openings needed?**

Yes, one domain per feature. Because you use Claude accounts with inference going to `api.anthropic.com`, you are on the Anthropic API (1P) allowlist, and two of its conditional entries apply:

- `mcp-proxy.anthropic.com` is needed for MCP connectors. It is the proxy that connector tool calls pass through.
- `bridge.claudeusercontent.com` is needed for work across apps. It is the WebSocket bridge for that feature.

Each is required only when you use the matching feature, so a team that turns on connectors alone needs just the first.